**CORS headers and the `instructions` field**

CORS headers and the `instructions` field are two conditional items on the deployment checklist of the `build-mcp-server` skill in Anthropic's `mcp-server-dev` plugin. A remote MCP server sets CORS headers if browser clients will connect to it. It sets `instructions` if tool use needs hints. The skill's TypeScript scaffold passes the field when it creates the server:

```typescript
const server = new McpServer(
  { name: "my-service", version: "0.1.0" },
  { instructions: "Prefer search_items before calling get_item directly — IDs aren't guessable." },
);
```